**I run a small business and I'm honestly hopeless with Excel and PowerPoint. What kind of work could Claude's file creation take off my plate?**

Quite a lot, and you don't need specialized software skills for any of it. Code execution and file creation lets Claude run code in the chat to build documents for you. Ask for a financial model in Excel and you get working formulas. Upload your data and Claude can perform advanced analyses on it. It can also produce reports that include charts and visualizations, or take a document you already have and generate a presentation from it. You direct all of this by chatting with Claude.